`compile_single_rule`, a Python helper in the Claude Cookbook guide "Content policy enforcement with Claude", can turn one sentence into several rules. In the guide's run, "Sign-up bonus offers greater than $1000 must be flagged for review, and in New Jersey they are blocked outright" became two rules. Both trigger when `signup_bonus_over_1000 eq true`. The `flag` rule is scoped to `not state eq "NJ"`, and the `block` rule is scoped to `state eq "NJ"`. The policy is synthetic and represents no real advertising requirement.